The event planners at Lucía's company write their agendas in Markdown, with a heading and a bulleted list of talk times. Lucía is making one agenda attachable in Claude Code through the company's MCP server and considers adding a note to the text explaining its format.

There is a standard place for that information. An MCP resource, the data a server offers for attaching, carries a MIME type, which is a standard label for the data's format. In version 2 of the MCP Python SDK, she sets it with the `mime_type` argument of `@mcp.resource()`:

```python
@mcp.resource("agenda://spring-workshop", mime_type="text/markdown")
```

The value `text/markdown` tells Claude Code that the agenda is written in Markdown. When the server responds, the label comes back in the `mimeType` field alongside the address and the text.